**Q: New to Claude Managed Agents. I want live subagent streaming, sessions that start on creation, per-agent effort, and updates without a version. Do I need a separate beta flag for each one?**

One header covers all four. Per-thread `event_deltas`, `initial_events` on session create, `model.effort`, and the optional version on `agents.update` all use the standard Claude Managed Agents beta header, `managed-agents-2026-04-01`. In the Anthropic Python SDK, you pass it through the `betas` argument. A constant keeps it consistent across calls:

```python
import anthropic

BETAS = ["managed-agents-2026-04-01"]
client = anthropic.Anthropic()
```

Each call then takes `betas=BETAS`, as in `client.beta.agents.create(..., betas=BETAS)`. The header is separate from the SDK version: `initial_events`, thread-level `event_deltas`, and `model.effort` also need `anthropic>=0.118.0`.